An open-source media player project uses an agent to triage bugs in a repository with dozens of committers. A maintainer notices the agent following instructions that a contributor added, and asks for a switch that blocks this.

On a self-hosted Claude Managed Agents server, an agent can follow skills in the `.claude/skills` directory of its session's repositories. Anyone who can commit there can therefore instruct the agent.

The related setting is `git.repository_skills` (`CMA_GIT__REPOSITORY_SKILLS`), which is `true` by default. It controls whether the server tells the session's agent to look for skills in that directory.

```yaml
git:
  repository_skills: false
```

This is weaker than the block the maintainer asked for. With `false`, the server stops giving the pointer, but an agent that lists the repository's files can still come across a skill and follow it. Who can commit to that directory still matters under either value.